Someone hoping a colleague can pick up a Claude conversation where it left off won't get that by inviting them to the chat. An invited person can't send a reply or carry the conversation forward. Copying the chat to their own account and downloading its files are blocked as well, and the sharer can't grant editing rights. These restrictions exist because chats shared with specific people on claude.ai are view only.